A contractor building a fleet-maintenance agent has written two request functions: one for the first call and another for later calls that must reuse the environment where Claude's script is running. He would like a single call that covers both.

The Claude Cookbook tutorial on Programmatic Tool Calling (PTC), dated November 24, 2025, does this with the Anthropic Python SDK. PTC lets Claude write code that calls tools in a code execution container, and it requires the beta messages API.

```python
MODEL = "claude-sonnet-4-6"
container_id = None

response = client.beta.messages.create(
    model=MODEL,
    max_tokens=4000,
    tools=ptc_tools,
    messages=messages,
    betas=["advanced-tool-use-2025-11-20"],
    extra_body={"container": container_id} if container_id else None,
)
```

Because `container_id` starts as `None`, the first request sends no container. The loop then stores `response.container.id` for later requests, which only stateful workflows need. `ptc_tools` contains tools with `allowed_callers` plus the code execution tool.